Say a developer has written a system prompt, selected tools for an agent, and now needs to know whether the two together lead to the behavior they expect. In Claude Managed Agents, a beta feature, the fastest route to an answer skips code. The developer stays on the configuration page in the Claude Console, starts a test session and sends messages through the inline session runner.